`GET /v1/organizations/plugins/{plugin_id}/versions` is the Claude Enterprise Plugins API endpoint that lists a plugin's versions, each an immutable snapshot of one upload. Results are ordered by `created_at` descending, so the first item is the version that the plugin's `latest_version_id` identifies. The `limit` parameter accepts values from 1 to 1,000. The call needs an Enterprise Admin API key with the `read:plugins` scope.